**Question: Fresh clone of the copilot-kit-ag-ui demo, nothing provisioned, and the server won't even start. Is that a bug?**

If the server has no agent identity, the failure is intentional. The copilot-kit-ag-ui demo in Anthropic's claude-quickstarts repository needs that identity to boot, and it accepts either of two sources. One is a `claude-lock.json` file, which `ant apply agents environments` creates. The other is the three ID environment variables: `ANTHROPIC_ENVIRONMENT_ID`, `ANTHROPIC_AGENT_ID` and `ANTHROPIC_AGENT_VERSION`. The demo's Claude Code skill `verify` lists this as a gotcha: "Missing both is a deliberate boot failure." Supply the lock file or the variables. For wiring tests without a live agent turn, placeholder values such as `env_x`, `agent_x` and `1` are enough to boot.